**Small tweak only. How does the scientific-problem-selection workflow handle that?**

A small tweak counts as a minor refinement in the iteration protocol of the Meta-Framework in the Bio-Research plugin's scientific-problem-selection skill, and it takes three steps. First, update the specific document affected, for example by adjusting the parameter strategy. Second, check downstream effects by asking whether the change alters anything else. Third, update the integration document so that everything stays coherent. Returning to an earlier skill and rerunning the workflow belongs to the separate protocol for major revisions.